**Cheat sheet wanted: Go Managed Agents params, plain value versus `anthropic.String`/`Int`/`Bool`?**

For the common agent and session calls in Anthropic's Go SDK, the split is as follows.

Plain values are used for `Name` on an agent, `EnvironmentID` on a session, and the agent `ID` that a session refers to.

Helper wrappers are used for the others: `anthropic.String(...)` for `System` and `Title`, `anthropic.Int(...)` for `Version`, and `anthropic.Bool(...)` for a tool's `Enabled`.

A single struct can mix the two styles, as in the agent reference passed to a session:

```go
&anthropic.BetaManagedAgentsAgentParams{
    ID:      agent.ID,
    Version: anthropic.Int(agent.Version),
}
```

The session params mix them too, with `EnvironmentID: environment.ID` sitting next to `Title: anthropic.String("Quickstart session")`.